Developers on a Claude apps gateway may see requests fail with a `400` until they choose a model themselves, for example with `/model`. The cause can be a policy whose `availableModels` list leaves out Claude Code's default model. Provided the list holds a built-in ID like `claude-sonnet-4-6` or an alias like `sonnet`, one more key in that `cli` block starts sessions on a listed model and points Default in `/model` at it: `enforceAvailableModels: true`.

```yaml
- match: { groups: [eng-contractors] }
  cli:
    availableModels: [claude-sonnet-4-6]
    enforceAvailableModels: true
```